**The Who can link setting and what approval changes**

An OAuth app for Signing in with Claude, a Beta Service, has a setting called **Who can link** on its **Settings** tab in the Claude Console. It controls which Claude users can sign in to your product through the app, including people who sign up from your connector with **Continue with Claude**.

When the setting reads **Test users only**, a tester who can't sign in should have their email address added to the app's **Test users** list.

When the setting limits the app to your organization, people outside your Claude Console organization reach an approval page that reads "Can't sign in to" followed by the app's name. The remedy is to open the app to other people, and the outcome depends on Anthropic's approval. For an approved app, anyone can sign in after a few minutes. For an unapproved app, sign-in is restricted to test users until approval arrives.

The second case has a side effect. Organization members who aren't test users lose sign-in at the moment you open an unapproved app. Up to 10 of them can keep access if you add them as test users in the same save.

Approval of the app and approval of a connector are separate outcomes. Anthropic can approve an app while not approving a connector that was submitted with it, so read each connector's status in the **Sign-up with Claude** column of its row. If the app's review is already under way, the **Settings** tab might offer **Submit for review** under **Connectors**. Used from the organization's default workspace, it adds connectors to that same review.